Odalys maintains a small open-source library, and her project has a house style for the byline at the bottom of commits and pull requests. Having used Claude Code, Anthropic's agentic coding tool, for a while, she knows an older option called `includeCoAuthoredBy`. She asks a co-maintainer whether there is now a way to shape the byline herself.

The answer is the `attribution` setting, added in Claude Code 2.0.62 to customize commit and PR bylines. It deprecates `includeCoAuthoredBy`, so `attribution` is the setting she should use from that version on.

Version 2.0.62 brought one other change, which she sees when Claude Code asks her a multiple-choice question: the recommended option carries a "(Recommended)" indicator and is moved to the top of the list.